Superior grasp of complex technical questions, safe treatment of sensitive data, and skill at both understanding and producing executable code were the qualities that decided one developer-tools company's model evaluation. Bito had compared a range of AI models, and CEO Amar Goel named those strengths as the reasons it settled on Claude, adding that the executable-code ability was what separated Claude from other large language models.